Whatever sits in a system message, Claude follows as an instruction from the developer. That makes it the wrong home for an `AGENTS.md`, a `CLAUDE.md` or stored memory that others can change and the user would not expect Claude to trust. The text of a user message is also excluded, as is `system` when starting a new conversation. Every version of such content, the initial one included, reaches Claude through a `tool_result` block.